**Q: How do I write a tool entry for an agent in HCL? I can't work out where the tool's type is supposed to go.**

In the Anthropic Terraform provider (`anthropics/anthropic`, in beta), the type is the key. Each entry in a Claude Managed Agents agent's `tools` is keyed by tool type, like this:

```hcl
{ agent_toolset_20260401 = {} }
```

On Claude Managed Agents on Amazon Bedrock (`platform = "bedrock"`), an agent that should use a memory store needs this entry added to its `tools`:

```hcl
{ memory_toolset_20261030 = {} }
```

Don't derive these entries from a Claude API request body, because the Terraform shapes can differ from the API's. The resource's Terraform Registry page lists the arguments, and `examples/` in the `anthropics/terraform-provider-anthropic` repository has working configurations.